A growth marketer remembers which video model was cheapest when she ran a batch last season and asks Claude to compare options on that basis. Claude is using the QuickDesign CLI skill, from the `quickdesign` plugin in Anthropic's claude-plugins-community repository.

Her memory may be out of date. QuickDesign's model registry, its list of available models, is database-driven and changes over time: new providers arrive, versions are retired and tiers are repriced. The skill therefore tells Claude not to hardcode model assumptions and to query the registry first when picking between alternatives. A live check looks like this:

```bash
quickdesign video models
quickdesign cost --category video
```

The first command shows which video models are active now, and the second shows the video category's costs, so the comparison rests on current entries instead of last season's.